`ZOOM_CLIENT_ID`, `ZOOM_CLIENT_SECRET` and `ZOOM_SECRET_TOKEN` are the environment variables that the `zoom-rtms` skill lists for a manual implementation of Zoom Realtime Media Streams (RTMS), meaning one written without the SDK. The skill belongs to the partner-built Zoom plugin in anthropics/knowledge-work-plugins. `ZOOM_SECRET_TOKEN` is the webhook token, and it is used for webhook validation.

```bash
ZOOM_CLIENT_ID=your_client_id
ZOOM_CLIENT_SECRET=your_client_secret
ZOOM_SECRET_TOKEN=your_webhook_token   # For webhook validation
```